**Administrator's checklist for rolling out Claude Code 2.1.354**

Claude Code 2.1.354 introduced Claude Opus 5.6 and Claude Sonnet 5.6 and altered several organization-level behaviors. Work through these checks before or during a rollout.

1. **Review the allowed-model list.** With `enforceAvailableModels`, a list that permits the previous default model but not the new one now keeps the previous default instead of taking the first entry. Separately, accounts that lack the new Opus or Sonnet are switched to an older one on three providers: Claude Platform on AWS, Claude Models on Google Cloud (Anthropic managed) and Amazon Bedrock (Mantle).

2. **Prepare users with logins from another organization.** If `forceLoginOrgUUID` is combined with `forceRemoteSettingsRefresh`, some of their sessions no longer start. They should run `claude auth logout`, then `claude auth login`.

3. **Check managed `PostToolUse` hooks.** Rewriting the output of a failed tool call leaves it an error, so these hooks can't convert a failure into a success.

4. **Decide how `mcp_tool` hooks should fail.** A server restart or a connection that keeps dropping now leads to a retry instead of a block, so a hook may run twice. Add `"onFailure": "block"` to block if the retry fails.

5. **Confirm what traces contain.** Under detailed beta tracing, `OTEL_LOG_ASSISTANT_RESPONSES=0` also removes `response.model_output` from request spans. To keep that attribute, set the variable to `1` or unset it.

6. **Consider Code Review limits.** The Code Review admin settings offer optional monthly spend limits per repository, either a default for each repository or a limit for a single one, so that one busy repository doesn't use up the budget.